**The "monthly spend limit" entered while approving an app**

During approval on `auth.claude.com`, a customer can type an amount on the **Set a monthly spend limit** screen. That amount restricts only what the app being approved may bill them per month, in US dollars. It doesn't change the organization's **Monthly spend limit** under Spend limits, which covers everything the organization uses and may be the lower of the two. In Linked billing (beta on Claude Platform), the per-app amount is called the app's spend cap.